A developer deploys a newsletter-drafting service as a container. He was given a single token string for Amazon Bedrock, with no AWS key pair, and he wants the deployment to inject it so that it stays out of the Python code that calls Claude.

That string is a bearer token, an alternative to AWS credentials for authenticating with Bedrock. The environment variable for it is `AWS_BEARER_TOKEN_BEDROCK`. The Anthropic SDK reads this variable when it resolves credentials from the environment:

```bash
export AWS_BEARER_TOKEN_BEDROCK="your-bearer-token"
```

```python
from anthropic import AnthropicBedrock

client = AnthropicBedrock(aws_region="us-west-2")
```

`AnthropicBedrock` is the Python client for Claude on the `bedrock-runtime` endpoint. The variable is one of two routes. If the service obtains the token at run time, it can pass the value straight to the SDK client, which in Python is `AnthropicBedrock(api_key="your-bearer-token", aws_region="us-west-2")`.